Event deltas are preview events in Claude Managed Agents (beta) that exist only on streams. The server never writes them to the session's event history. A stream connection, whether session-level or per-thread, receives them only after opting in through the `event_deltas` parameter. The spelling depends on the client: curl uses `event_deltas[]`, the CLI uses `--event-delta`, the Java and PHP SDKs use `eventDeltas`, and the C# and Go SDKs use `EventDeltas`.